**The `'Bash'` matcher in Claude Agent SDK hooks**

A `'Bash'` matcher makes Claude Agent SDK hook callbacks run for Bash commands; a matcher is the pattern that filters which tool calls trigger a hook. On Claude Code v2.1.314 or later its reach is wider: the same callbacks also run for Monitor commands on two events, `PreToolUse` and `PermissionRequest`. For those Monitor commands, the callbacks are able to deny the command but cannot approve it.

```python
hooks={"PreToolUse": [HookMatcher(matcher="Bash", hooks=[my_callback])]}
```

In this Python snippet, `my_callback` is your own function.